**Q: All I need from the user is a go-ahead, no data. Do I have to add a dummy checkbox to the MCP elicitation schema?**

A dummy field is unnecessary. In the 2026-07-28 Model Context Protocol (MCP) specification, a server asks only for approval by sending a form mode elicitation request whose `requestedSchema` has `"properties": {}`:

```json
{
  "method": "elicitation/create",
  "params": {
    "mode": "form",
    "message": "Please approve this step",
    "requestedSchema": {
      "type": "object",
      "properties": {}
    }
  }
}
```

When the user approves, the accepted response carries empty content:

```json
{
  "action": "accept",
  "content": {}
}
```

Use `message` to explain why approval is needed. Clients must also offer the user clear decline and cancel options.